**Setup ran at 14:10. My proxy log has a reload line from 13:40. Am I done waiting? (Claude Enterprise MCP tunnel, Docker Compose, new CA from setup.)**

That entry is too early to count. While switching to a certificate authority (CA) that setup added, you need a `TLS certificate reloaded` line whose time falls after the setup run, so later than 14:10 in your case. From the deployment directory, keep rerunning:

```bash
docker compose logs --since 1h mcp-proxy
```

If 2 minutes go by without a qualifying line, create the proxy and tunnel client containers again instead. For research preview tunnels, this applies only on release 3.0.0 or later.